**Checking trace delivery from a Google Cloud project**

Oskar looks after the cloud setup of a publishing house that uses Claude through Google Cloud, in the Anthropic managed form. He works with `gcloud` all day and wants to confirm that his trace backend accepts a delivery.

On Google Cloud (Anthropic managed), the telemetry destination test is an empty POST to `claude.googleapis.com`, authenticated with an access token from `gcloud`:

```bash
curl https://claude.googleapis.com/v1/projects/$ANTHROPIC_GOOGLE_CLOUD_PROJECT/locations/global/claudeOrganization/invoke/v1/organizations/telemetry_destinations/$DESTINATION_ID/test \
    -X POST \
    -H 'Content-Length: 0' \
    -H 'anthropic-version: 2026-10-21' \
    -H "Authorization: Bearer $(gcloud auth application-default print-access-token)"
```

The URL names the project and the `global` location, then places the Claude API path after `claudeOrganization/invoke`. Oskar fills in his project and the destination ID, which starts with `tdst_`. One span named `anthropic.test` is sent. The reply is 200 whether or not it was delivered, and `result.type` says `success` or `failure`.